**Q: My single-agent-loop-kit plan marks one subagent `keep`. I take it that one doesn't get wrapped as a tool at all?**

That's right. In the skill in Anthropic's single-agent-loop-kit, a `keep` verdict means a full handoff, and step 4 leaves that subagent alone. Wrapping as a tool is for subagents with the verdict `as-tool` and for those that lost their fold comparison, the test of turning a subagent into a skill and tools in the main agent. Step 4 asks for one thing on a `keep` row: when control comes back from the subagent, the main agent must be told what happened, so that the rest of the conversation has that context.